The launch command `claude --effort ultracode` starts a Claude Code session with ultracode already on. Ultracode is the setting under which Claude plans a dynamic workflow, a script orchestrating many subagents, for each substantive task without being asked. The flag has a second effect: it sets the session's effort level to `xhigh`.

```text
claude --effort ultracode
```

This differs from typing `/effort ultracode` inside a session, which since v2.1.284 enables ultracode at whatever effort level the session is using.